**Q: My Claude API key worked yesterday. Today I opened a fresh terminal and the SDK acts like there's no key. I thought `export` saved it permanently?**

It doesn't. This command sets the key for the current shell session only:

```bash
export ANTHROPIC_API_KEY="sk-ant-..."
```

A new terminal is a new session, so run the command again there with the API key you created. Once the variable is set, the Claude SDK and Anthropic's `ant` CLI both read `ANTHROPIC_API_KEY` automatically, and your code doesn't need to pass it along. Making the key available in every new shell, or setting it on Windows, takes a different setup, which the API key part of the CLI authentication options page describes.